**US-only inference in Claude Enterprise**

US-only inference is a Claude Enterprise setting that keeps inference, the step in which a Claude model processes a request and produces a response, in the US. Anthropic has made it generally available. The setting is self-serve: a Claude Enterprise organization on a usage-based plan can turn it on itself.